**Expected answers are fixed facts, so once verified they stay right, yes? Asking about the eval for our coding helper built on the Claude API.**

Not always. An expected answer can go stale. One way it happens is that a library changes its default in a new version, and the answer recorded for a case still reflects the old default. If you spot this during an audit, name both the case and the cause: "Case 14's expected answer looks stale - the library changed its default in v3". That wording is actionable, since the eval's author knows which case to open and what to verify. A general comment such as "some labels may be stale" is not actionable.